**Two Binder Gauntlet back-tests compared**

The file `binder-gauntlet/backtests.md` in the anthropics/life-sciences GitHub repository holds two computed back-tests for de novo binder design, both of which a user can repeat on another target. They ask different questions and call for different inputs.

| | Control back-test | Developability comparison |
|---|---|---|
| Question | Does the screen recognise known binders and reject non-binders? | Do designs resemble proteins given to patients on computed descriptors? |
| Part of the `binder-gauntlet` skill | Part A3, "controls through the identical protocol" | Part B, "developability profile" |
| On a new target | Swap in that target's sequences | Keep the published panel, or build a new one |

**The control back-test** is Part A3 at a scale larger than one design session would afford, though it omits one A3 item, a decoy target sharing PD-L1's fold class. On the PD-L1 sample target it screened 26 public sequences, and one data-centre GPU finished them in under an hour. For a new target the set is rebuilt. Binders consist of the natural partner from a deposited complex, any public engineered binder, and known binders in every available format. Antibodies are made single-chain as on the back-tests page and labelled as the user's construction. The remaining controls are a shuffle, two or three unrelated folded proteins of similar size, and decoys in the same format that bind other targets.

**The developability comparison** turns on the kind of design. The published panel stays in use when the designs are small proteins. Otherwise the user selects publicly sequenced references of matching modality and size, drawing on INN records in ChEMBL and, where they exist, deposited structures with the partner.